Before digging deep into a broken Zoom Meeting SDK integration on Electron, a developer can run a short set of preflight checks. Zoom's partner-built plugin in the anthropics/knowledge-work-plugins GitHub repository keeps those checks at `skills/meeting-sdk/electron/RUNBOOK.md`, under the title Meeting SDK Electron 5-Minute Preflight Runbook. Having such a file is recommended as an operational convention but is optional for the skill, whose actual entrypoint is the separate file `SKILL.md`.